Suppose code rewrites an earlier message in a conversation on Claude Fable 5.2 or Claude Mythos 5.2 and sends back the thinking blocks that followed it. The edit invalidates those blocks, so the request fails the Claude API's prefix check, the test for changes ahead of a thinking block. The response is a 400 error whose message reads `The block is bound to a different conversation`.